**Walkthrough: the life of one Claude Managed Agents session**

Follow a session that updates a recipe site's build scripts. It relies on four Claude Managed Agents capabilities, all released on August 7, 2026.

*Before the session exists.* The team creates the agent and puts `inference_geo` inside its `model` object. That field decides where model inference runs. The value set on the agent can be overridden for a single session.

*At session start.* The session mounts the site's GitHub repository. Any skills kept in the `.claude/skills` directory at the repository root are discovered automatically at this moment, and the agent has them for the duration of that session.

*In the middle of a turn.* The agent must choose between two ways of restructuring the build. Its multiagent roster contains a `{"type": "advisor"}` entry with a `model` naming whom to consult, so the session's primary thread asks that model for strategic guidance without ending the turn. An advisor has to be at least as capable as the model the agent itself runs on.

*When the money runs out.* The session carries a budget, a hard cap on its spend priced at public list rates. Budget amounts are in cents, so the team's "500" allows $5. On reaching it, the session does not begin another model request; it pauses and reports the stop reason `budget_reached`.

*Afterward.* An engineer looks over the progress and raises the amount, and the session resumes. Removing the budget would have resumed it as well.